**Q: I remember Salesforce refusing an activity that points at both a Lead and an Opportunity. Is that correct, and what does crm-autopilot do about it?**

That is correct: Salesforce rejects an activity that names a Lead and an Opportunity together. The `crm-autopilot` skill in Anthropic's small-business plugin accounts for this whenever an email lookup matches an unconverted `Lead` instead of a `Contact`.

In that case the skill reports the match as a lead. It logs the activity with `WhoId`, the field for the person, set to the lead's `Id`, and it sets no `WhatId`, the field that would link the opportunity. It then tells the business owner that the deal is unset and that it attaches once the lead is converted.